**Q: I'm writing a switch statement over plugin marketplace sources for our Claude API integration. The type signature ends in "or 2 more". What's the full set of values?**

There are five. In the Claude API's Plugin Marketplaces endpoints, the `PluginMarketplaceSource` type is summarized this way:

```
PluginMarketplaceSource = "directory" or "github" or "gitlab" or 2 more
```

The two values hidden behind "2 more" are `"manual"` and `"public_git"`. Your switch statement therefore needs cases for `"directory"`, `"github"`, `"gitlab"`, `"manual"` and `"public_git"`. All five are lowercase strings, `"public_git"` is written with an underscore, and it is a separate value from both `"github"` and `"gitlab"`.